**Why some sessions still emit safety events**

Claude Code sessions on Amazon Bedrock, Google Cloud's Agent Platform, or Microsoft Foundry may go on exporting an OpenTelemetry event that other sessions have dropped. This applies to v2.1.307 through v2.1.311, where sending ends at a session's next feature-flag refresh. Sessions like these don't fetch feature flags, so they can continue to send it. The event in question is `claude_code.safety_event`, which v2.1.312 and later never send on any platform.